**Monitors in Claude Code plugins**

A monitor is a plugin component for Claude Code: a shell command that runs in the background for the whole session. Whatever it prints reaches Claude as notifications, which lets Claude react to a log or a status change without being asked to watch it. The command runs in a shell, in the session's current working directory. It has the user's full permissions and runs outside the sandbox.